The whole browser toolset is declared to the API through a single `tools[]` entry, and you may want a further field on it, such as `cache_control` with `type: 'ephemeral'`. The Anthropic TypeScript SDK sends none of these additional fields unless you ask for them. For the beta toolset `browser_toolset_20260801`, the option that adds them is `toolConfigs`:

```ts
const options = { toolConfigs: { cache_control: { type: 'ephemeral' } } };
```

Give it to your `BetaAbstractBrowserToolset20260801` subclass at construction.